Proposed spending caps for a Claude Enterprise rollout should reach the budget holder with an account of the usage that explains them. The right recipient is someone able to commit money to the rollout, for instance a finance partner, or the executive who carries it as a line item. The Owner prepares the caps and the usage story and takes part in the choice. This decision on caps and escalation is the one called Spend.